**What does Crunchbase say people would actually use its MCP listing for?**

Crunchbase gives four uses for Crunchbase MCP, its Claude marketplace listing that brings private market data and predictive signals into AI tools and agents. Three of them concern your own research: identifying high-growth companies, running diligence in seconds, and acting on opportunities before other firms catch on. The fourth applies to a company with its own product, which Crunchbase says can give its customers foresight into market movements directly in that product, "without the engineering lift." These are Crunchbase's own descriptions of the benefits, including the claim about speed.